Power users, the top 10%, begin at the 90th percentile (p90), and extreme users, the top 1%, at p99. The typical user sits at p50, the median, flanked by the first quartile at p25 and the third at p75. The normal range runs from a low end at p5 to a high end at p95, while p1 marks the bottom 1%, a floor or minimum typical value. Reporting these eight points says more about a metric than its mean does, according to the statistical-analysis skill in the Data Analyst plugin from Anthropic's knowledge-work-plugins repository.